Hana owns an online ceramics shop. Her orders, payments and customer records sit in different services from her ads, and she doubts that a plugin named for advertising would reach any of them.

According to its listing in the Claude marketplace, the Windsor.ai Ads and Marketing Data plugin goes beyond its main ad and social sources, such as Google Ads, Meta Ads and Instagram. It also covers LinkedIn, Shopify, Google Merchant Center, Amazon, Threads, Microsoft Ads, GoHighLevel, HubSpot, Salesforce and Stripe. The listing extends this to "the rest of Windsor.ai's 350+ sources."

Hana sells on Shopify and Amazon, takes payments with Stripe and tracks customers in HubSpot, and all four appear by name. With the plugin from https://claude.com/marketplace/plugins/windsor-ai, she can analyze them through Windsor.ai in Claude, Cowork or Claude Code.